Order matters when a client wants to talk to a Claude Managed Agents (beta) agent while tool calls are unanswered. Answers to the calls go first and the `user.message` goes second. Reversing that order returns 400, even when the message only asks the agent to stop or continue its workflow runs. With async tools the message usually does go through. The state in which this rejection occurs is a session that is `idle` with `requires_action`.